# Get Artifact Activity (Claude API, beta)

Get Artifact Activity is a beta endpoint in the organization analytics part of the Claude API. It is called with the HTTP GET method at this path:

```
GET /v1/organizations/analytics/artifacts
```

The endpoint returns activity on the creation of artifacts, and a request covers a given day. Its results are broken out by MIME type, the standard label that identifies a content format. Anthropic's API reference lists it on the Artifacts page under the beta organization analytics documentation.